Subagent delegation in Claude Managed Agents (beta) means that the session's agent assigns tasks to other agents and reads their reports. It fits two situations. The first is when the agent should follow up with a subagent after that subagent reports. The second is when the agent needs specialists that you list, each having its own system prompt and tools.